Whatagraph Marketing, a plugin in the Claude marketplace, names seven items with hyphenated names among what it includes: account-changes, add-missing-data, budget-pacing, client-setup, creative-review, daily-check and portfolio-check. They appear on the listing alongside a Whatagraph connector for mcp.whatagraph.com. Each item comes with its own description of a marketing job that it performs on a user's Whatagraph data, such as reviewing creatives or pacing budgets.